# Questions about blocked content in the Code tab's preview (Claude for Government)

**Why does a previewed page in Claude Desktop fail to load outside content?**
From Claude Desktop 6.6395.0, the preview in the Code tab is limited by **Allowed network hosts**, the Claude for Government list of hostnames that tools may reach. Once the agency has saved a list at any level that applies to the member, previewed pages load content only from the listed hosts and `localhost`.

**Does an empty list count?**
Yes. A saved empty list triggers the limit too, which leaves `localhost` as the only place a previewed page can load content from.

**How can an administrator tell whether a saved list applies to someone?**
On the **Config** page of the admin portal, look up the member in **Compare config across levels** and select **Final only**. When **Set by** reads **Anthropic default**, the agency has saved no list for that member.

**The host is listed by its IP address. Why is it still blocked?**
The list takes hostnames and wildcard patterns such as `*.example.com`. IP addresses and ports are not valid entries, and a host matches by its name rather than by the address that name resolves to.

**What about a short internal name or a broad wildcard?**
Claude Desktop ignores both `intranet`, which has no dot, and `*.gov`, which is a wildcard for a top-level domain. Write the full domain and its subdomains as two entries, for instance `example.gov` and `*.example.gov`.

**How many hosts fit?**
Up to 200. Hostnames added through **Add package registries** each take one of those 200 places.